Keeping single sign-on functional for a Claude Team, Enterprise or Console organization takes occasional maintenance: after the Identity Provider's credential is rotated or reaches its expiry, an administrator must enter the update in Claude or Console. Letting it lapse while SSO is required means nobody can sign in to make that update. Which credential is involved depends on the connection type. OpenID Connect uses a client secret, and SAML uses the provider's X.509 signing certificate.